**ID and domain in my config both match what claude.ai shows, yet MCP tunnel setup still logs `Each tunnel has its own domain`. How?**

In that case setup stored a wrong value, so the stored tunnel domain or ID is what needs correcting; follow the procedure for correcting the wrong tunnel domain or ID. You did the right first step, which is comparing both values with the tunnel's page in claude.ai (an Owner opens it from **Organization settings > Tunnels**) and fixing whichever is wrong. The same page diagnoses a 404 with `Tunnel not found`: compare the tunnel ID and correct yours if it differs. If that ID matches, the setup token belongs to another tunnel, and you run setup with a new token.